**Anthropic's three-layer prompt injection defense**

Anthropic's defense against prompt injection in Claude's browser and computer use operates at three layers: training-time robustness, real-time classifiers and continuous red teaming. In the third layer, Anthropic's security researchers continuously probe the defenses, and the company participates in external adversarial evaluations. Anthropic said in May 2026 that it had continued to invest heavily in all three since its initial computer use research preview. It added that each new model generation incorporates stronger training-time defenses and more capable classifiers.